A data analyst named Tomás is building a leaderboard from his company's Claude activity data. He wants the biggest numbers at the top, and he wonders whether he has to ask for that or whether it happens without asking.

In the Claude organization Analytics API, sort direction is set by `AnalyticsOrder`, which is either `"asc"` or `"desc"`. The direction applies to `order_by`. If `order_by` is omitted, it applies to the endpoint's default sort field.

The default depends on what is being sorted. For the endpoint's sort column the default is `asc`. When `order_by` names a metric, the default is `desc`, which gives a top-N ranking. So once Tomás orders by a metric, the highest values come first. To see the lowest values first, he has to choose `"asc"` himself.